An accounting tutor app asks Claude to solve depreciation exercises. The developer wants each one tackled the way the course teaches it, but describing that approach in the abstract has given uneven results.

Worked examples fit this need. On current Claude models (Claude 4.6 and later models and Claude Haiku 4.5), multishot examples, meaning several solved samples placed in the prompt, shape how Claude approaches similar problems inside its own thinking blocks, the parts of a Claude API response that hold its reasoning. Each example should have three parts: the problem, the method to apply, and the expected answer.

```text
Problem: A machine costs 10,000 and lasts 5 years with no resale value. Find yearly depreciation.
Method: Divide the cost evenly across the useful life.
Expected answer: 2,000 per year.
```

The developer adds a few more samples in this form ahead of the student's exercise.